**How do I let Claude in our Slack engineering channel reach our GitHub repos and other tools from a script?**

Use a Claude Tag Bundle, which is a named set of access to your organization's tools. In the Claude Tag API, a beta for Claude Enterprise organizations only, Bundles are how you give Claude that access. The API attaches a Bundle to a Slack channel or to a workspace.

It also changes what the Bundle contains: its instructions, GitHub repositories, loaded plugins, service credentials, and allowed or blocked domains. Not every edit goes through, though. The API accepts or refuses each Bundle change according to the Bundle rules and limits, so consult those when a change is refused. Your Enterprise Admin API key needs the `write:claude_tag` scope to make changes.